**How do I list the languages people can speak for Zoom Video SDK captions on Windows?**

Call `getAvailableSpokenLanguages()` on the live transcription helper, the object returned by `getLiveTranscriptionHelper()`. It returns an `IVideoSDKVector<ILiveTranscriptionLanguage*>*`. The example in the partner-built Zoom plugin, from Anthropic's knowledge-work-plugins repository, checks that the list is not null and walks it with `GetCount()` and `GetItem(i)`, copying each entry into a `std::vector<ILiveTranscriptionLanguage*>` named `languages`:

```cpp
IVideoSDKVector<ILiveTranscriptionLanguage*>* langList = 
    m_helper->getAvailableSpokenLanguages();

if (langList) {
    for (int i = 0; i < langList->GetCount(); i++) {
        languages.push_back(langList->GetItem(i));
    }
}
```

This loop sits in the example's `GetAvailableLanguages()` method, which fetches the helper first if it doesn't already have one.